# Worked example: four setup problems on a first Binder Gauntlet cluster run

Suppose a researcher moves Binder Gauntlet, from Anthropic's anthropics/life-sciences repository, onto Kubernetes (its Route B) and Claude Code submits the jobs. This case is illustrative; the diagnoses come from the cluster guide's troubleshooting table. `TOOLS.md` is the user's record of tool calls and cluster settings.

**The utility pod will not start.** This pod mounts the work volume for file copies, and it sits `Pending` with a volume event. Two causes fit: a storage class that does not support the access mode requested, or a ReadWriteOnce volume attached to a different node. `describe pvc` and `describe pod` distinguish them.

**The first GPU Job waits.** Its pod is `Pending`, and left alone the Job would end `DeadlineExceeded`. During the wait, the session runs:

```
kubectl --context <ctx> -n <ns> describe pod <pod-name>
```

The Events section names the reason. If the node selector or toleration matches no node, it is corrected in `TOOLS.md`. If no GPU of the selected kind is free or the namespace quota is used up, the options are waiting for quota or asking for fewer GPUs at once.

**The pod is scheduled but shows `ImagePullBackOff`.** Like `ErrImagePull`, this means a wrong image name or a namespace unable to read the registry. The researcher checks the image line in `TOOLS.md` and adds `imagePullSecrets` to both manifests. Had the container started and been denied permission under `/work`, the likely cause would be a non-root image user on a fresh root-owned volume, fixed by setting `securityContext.fsGroup` to that user's group in both manifests.

**A tool tries to download its weights.** Either the path inside the image differs from `TOOLS.md` or the tool fetches by default. The fix is to correct `TOOLS.md` and point the tool's weights or cache variable at the baked-in path.